# The WeatherService class in a Spring AI MCP server

In the Model Context Protocol (MCP), tools are functions that a server exposes for a language model to call, subject to user approval. The Java weather server built on Spring AI's MCP boot starter gathers its tools in one class, `WeatherService`.

```java
@Service
public class WeatherService {

	private final RestClient restClient;

	public WeatherService() {
		this.restClient = RestClient.builder()
			.baseUrl("https://api.weather.gov")
			.defaultHeader("Accept", "application/geo+json")
			.defaultHeader("User-Agent", "WeatherApiClient/1.0 (your@email.com)")
			.build();
	}

	@Tool(description = "Get weather forecast for a specific latitude/longitude")
	public String getWeatherForecastByLocation(double latitude, double longitude) {
		// query the API and format the forecast
	}
}
```

The constructor builds the REST client through which the class queries the National Weather Service API. Its base URL is `https://api.weather.gov`, and it has two default headers: `Accept` set to `application/geo+json`, and a `User-Agent` of `WeatherApiClient/1.0 (your@email.com)`.

Two annotations do different jobs. `@Service` sits on the class and auto-registers it in the Spring application context. `@Tool`, which comes from Spring AI, sits on a method and defines that method as an MCP tool with the given description, which makes tools simple to add and maintain. The auto-configuration then registers these tools with the MCP server automatically.

The finished class holds two tools. `getWeatherForecastByLocation` takes a latitude and a longitude as `double` values and reports the temperature with its unit, the wind speed and direction, and a detailed forecast description. Its companion, `getAlerts`, takes a US state and returns the active alerts there, each with its event type, affected area, severity, description and safety instructions.